**Sketch me the lifecycle of a document in the Claude Files API for a one-off Python batch job. Anything people forget?**

Think of three stages: upload once, reference the ID in every Messages API request, and delete at the end.

```python
# 1. Upload once
uploaded = client.files.upload(
    file=("contract.pdf", open("contract.pdf", "rb"), "application/pdf"),
)

# 2. Reference uploaded.id in each request
response = client.messages.create(
    model="claude-opus-5-6",
    max_tokens=16000,
    messages=[{
        "role": "user",
        "content": [
            {"type": "text", "text": "What are the key terms and conditions?"},
            {"type": "document", "source": {"type": "file", "file_id": uploaded.id}}
        ]
    }],
)

# 3. Clean up
client.files.delete(uploaded.id)
```

Repeat stage two as often as the job requires. Stage three matters because files persist until deleted or until their optional expiry, and total storage is 1 TB per organization. Deleting is free. Keep your local original, since uploaded files can't be downloaded back.